The chain-seams guide in Anthropic's Small Business plugin calls a falsely confirmed schedule a silent and slow failure. The owner agrees, hears "saved," and stops producing the report by hand. When nothing arrives, the owner first assumes it was missed and then concludes that the plugin is broken. From this the guide draws its rule: "Never tell an owner a schedule is set unless something was actually scheduled."